Priya maintains a Rails app that summarizes customer emails with Claude. Her dependency bot has opened a pull request that moves the Anthropic Ruby SDK (anthropic-sdk-ruby) from 1.82.0 to 2.0.0, and she wants to know whether she can merge it as casually as the earlier bumps.

This upgrade needs a review before it is merged. Version 2.0.0, released on 2026-10-21, added support for the new API version 2026-10-21, and the release listed that support under breaking changes. Priya should treat the move from 1.x as a deliberate migration and test her Claude calls on the new gem first.

The same release also helped anyone who lists spend limits from Ruby. Version 2.0.0 added a `workspace_id` filter and the `usage_tier` scope type to the list spend limits operation, so a script that only cares about one workspace's limits can filter by that workspace.